Rosa runs a small catering business from her MacBook and already uses Claude Code to help with her planning. She lives in Messages.app all day, answering suppliers and clients, and she wonders whether she could talk to Claude in that same window instead of switching over to a terminal.

The iMessage plugin, listed in the Claude plugin marketplace on claude.com, covers this. The listing describes it as an iMessage channel for Claude Code. It bridges Claude Code to iMessage on macOS, so a user can chat with Claude through Messages.app. After installing the plugin, Rosa grants her terminal Full Disk Access in macOS System Settings, runs `/imessage:configure` for guided setup, and then sends herself an iMessage to start the conversation with Claude.